# Design note: locking down a Claude apps gateway while keeping it observable

A Claude apps gateway can push settings to users' machines and must stay off the public internet. This note records how tighter access interacts with monitoring.

**Restricting clients by address.** `access_control.allow_cidrs` is the gateway's allow list of address ranges. The health endpoints sit outside it: `/healthz` and `/readyz` are both exempt. The allow list can therefore be limited to real clients, and probes continue to work against the locked-down listener.

**Probing each replica.** `GET /healthz` serves as the liveness probe. `GET /readyz` serves as the readiness probe and checks that the gateway's store can be reached. When a readiness grace period is configured, a replica whose store has stopped answering still reports ready for up to that long, so alerts built on `/readyz` can trail the start of an outage by that amount.

**Restricting clients by program.** A program other than Claude Code can try to use a developer's gateway token. Enabling `require_loaded_settings` makes the gateway reject most of these programs. The design treats it as partial coverage, since some are not rejected.

**The startup reminder.** Each start produces a single `WARNING` line telling the operator to keep the gateway off the public internet. The gateway writes it whatever the network setup, so a correctly isolated deployment sees it too. Setting `CLAUDE_GATEWAY_LOG_LEVEL=error` in the gateway's environment suppresses the line, but the log collector then gets nothing from the operational log except `ERROR` lines. The decision here is to leave the reminder visible and keep the other operational warnings.